**Q: Session tags changed. Which event?**

`ccr_session_tags_updated`. This activity in the Compliance API feed (GET `/v1/compliance/activities`) records that the tags on a Claude Code session were changed, meaning that a value was set or changed for some tag keys, or removed for others. The affected session is named in `session_id`, a string like "cse_01HX...".

```
GET /v1/compliance/activities?activity_types[]=ccr_session_tags_updated
```

Tag changes on a Claude Code routine, which the apps also call a scheduled task, are a separate type named `ccr_routine_tags_updated`. That one identifies its subject with `scheduled_task_id` in place of `session_id`, so filter on the session type when sessions are what you're tracking.